Reviewing a new dependency for Claude API access in a Ruby codebase usually raises a few questions, and Anthropic's library answers them as follows. The interpreter must be version 3.2.0 or later. HTTP transport is the standard library's `net/http`, while pooling of connections is handled through the `connection_pool` gem. YARD, RBS and RBI types and docstrings are included. The library is the Anthropic Ruby SDK, its gem name is `anthropic`, and `bundle add anthropic` installs it.